Holding the left mouse button down and letting it go are two distinct actions in the Claude Messages API's `computer` toolset. The press-and-hold action takes effect where the cursor currently sits; it is the `left_mouse_down` tool, described by `ComputerLeftMouseDownInput`. Releasing the left button is done by the `left_mouse_up` tool, described by `ComputerLeftMouseUpInput`. Calls to both tools carry `toolset_name: "computer"`.

```
left_mouse_down  ComputerLeftMouseDownInput
left_mouse_up    ComputerLeftMouseUpInput
```